Someone who wants to reach Grafana dashboards from Claude will find `get_dashboard_by_uid`, named for getting a dashboard by its UID, and `get_dashboard_panel_queries`, named for getting a dashboard's panel queries. The same tool list covers folder creation with `create_folder`, and snapshot creation and deletion with `create_snapshot` and `delete_snapshot`. These five tools come from the Grafana MCP Server, an MCP server listed as a plugin in the Claude marketplace on claude.com.